The worker build, covering the sandbox image and runtime you deploy for self-hosted Claude Managed Agents (beta), gets no inspection from Anthropic. Since Anthropic looks at neither piece, it cannot verify the build, and a supply-chain compromise in the image is undetectable from its side. Image quality and runtime hardening are yours to handle. Recommended practices include dropping unnecessary Linux capabilities, running as a non-root user, and using a read-only root filesystem.